**Can a conversation switch geography partway through?**

It cannot. A Claude Managed Agents session keeps the geography pin that it started with for as long as it lasts. A developer who wants a different pin, or none, has to arrange that up front: either on the agent, or for a single session through a `model` override supplied when the session is created, which can set the pin or clear it. The field that holds this fixed value is `inference_geo`, nested in the `model` object.